`result.result.type == "succeeded"` is the check that guards output collection for a Claude Message Batch in the Anthropic Python SDK. The loop runs over `client.messages.batches.results(batch.id)` and reads `msg = result.result.message` only when that check passes. It then stores the text of the first content block of type `"text"`, or an empty string if there is none, under the result's `custom_id`.

```python
results = {}
for result in client.messages.batches.results(batch.id):
    if result.result.type == "succeeded":
        msg = result.result.message
        results[result.custom_id] = next((b.text for b in msg.content if b.type == "text"), "")
```